**Our egress firewall logs show an older Claude apps gateway container hitting `api.anthropic.com/api/hello` once at boot. What is that, and is it safe to block?**

Blocking it didn't affect the gateway. Before Claude Code v2.1.227, the gateway's host process (the Claude Code CLI running `claude gateway`) sent a single `HEAD` request at boot to `/api/hello`. The target was `https://api.anthropic.com`, or `ANTHROPIC_BASE_URL` when the environment set that variable. The request carried no body and no credentials, and the process ignored the response, which is why an egress firewall could drop it harmlessly. The process skipped the request altogether when the environment set a proxy variable such as `HTTPS_PROXY` or an mTLS client certificate.